**One prompt at a time, results in the conversation**

Someone testing a custom skill from a Claude chat will see the test prompts handled one after another, with the results appearing right in the conversation. A person who wants a comparison against a run without the skill, or numbers such as pass rates, should move to Cowork or Claude Code, where the evaluation does more than it does in chat. This difference between surfaces belongs to Anthropic's `skill-creator` skill.